**Our admin attested an automatic control as Completed even though its check still fails. I expected the Compliance API to rate it `passed`, the way it does for accepted risks.**

The two attestations are treated differently. With a failing automatic check and a Completed attestation in effect, the Security posture page shows Passed, but the Security posture response rates the control `failed`. Your `failed` count can therefore exceed the page's, and your `passed` count can fall short of it.

An accepted risk in effect does earn `passed`, with `status` `failed_check_accepted_risk` on an automatic control or `attested_accepted_risk` on a manual one. The `failed` rating has one more member to remember: controls attested as Failed (`control_failed`).